**Five misconceptions about access to Claude usage and cost data**

*"Only an Admin API key can call the legacy Usage and Cost API."* A personal key or a service account key is also accepted, provided that it's scoped to the organization rather than to a single workspace. It carries the permissions of the user or service account that it belongs to.

*"Every Claude account can create an Admin API key."* An individual Claude Console account can't until it sets up an organization at `platform.claude.com/settings/organization`. Organizations on the claude.ai Team plan don't have the Admin API at all. A company with a Claude Console organization can use the Admin API through that organization.

*"On Google Cloud, both legacy endpoints work with an Admin API key."* On Claude Models on Google Cloud (Anthropic managed), the usage endpoint is the only Usage and Cost API endpoint offered. It takes Google Cloud credentials at the organization-level base URL, and among predefined IAM roles only `roles/claude.admin` permits the call. Cost figures come from the Usage and Cost Analytics API (beta) or the Console's Cost page.

*"A Console organization can use the Claude Enterprise Analytics API for cost and usage."* Those endpoints, which are legacy, are available to Claude Enterprise organizations only, and they expect an Analytics API key.

*"A parent company must pull a separate report from each child organization."* With Centralized Management, one report can cover them. An API key that has the `read:analytics` scope and was created at the parent organization level can read usage and cost across the child organizations, through the beta Usage and Cost Analytics API.